A beekeeping cooperative runs a Python service that turns hive inspection notes into tidy summaries with the Claude API. Its developer wants to sort failures into groups and assumes the HTTP number is the only handle available. The Claude API SDKs give two. One is the status code, `e.status_code` in Python. The other is the API error type string, a name such as `"overloaded_error"`, which every subclass of `APIStatusError` (the class for non-2xx HTTP responses) exposes.

```python
try:
    msg = client.messages.create(...)
except anthropic.APIStatusError as e:
    print(e.status_code, e.type)
```

An overloaded API shows up here as status 529 and as type `"overloaded_error"`, and the developer can group by either value. The type string is `.type` in Python, TypeScript, Ruby and PHP, `.errorType()` in Java and `.Type()` in Go.